**People here use the Claude in Chrome side panel all day, yet my usage count from the Compliance API looks tiny. I keep only rows where `product_surface == "claude_in_chrome"`. What am I dropping?**

That value identifies only local sessions, meaning conversations that ran on the user's machine. Your filter throws away two other kinds:

- Side panel conversations that ran as a Cowork session in the cloud. The remote session endpoints return these with `product_surface` `cowork_remote`.
- Side panel conversations that ran as a chat in the unified Claude experience. The chat endpoints return these.

A smarter filter won't fix it, because no field on a remote session or chat marks it as coming from Claude in Chrome. A Claude Enterprise organization can have more than one kind, so a complete export takes the local sessions, all `cowork_remote` sessions, and all chats.